`{"type": "adaptive"}` in the `thinking` field of a Claude Messages API request selects adaptive thinking, in which Claude determines whether and how much to think. Two more fields can sit beside it: `display`, which sets the text that thinking blocks hold, and `block_binding`, which needs the `thinking-binding-controls-2026-08-01` beta. `{"type": "disabled"}` means no thinking and accepts no other fields. Support for each type varies by model.

```json
{"thinking": {"type": "adaptive", "display": "summarized"}}
```